**Which citation data can still be sent after upgrading the Claude API version?**

Replaying Claude's earlier cited replies as `assistant` messages keeps working on Claude API version `2026-10-21`. So does enabling citations on a document or search result with `"citations": {"enabled": true}`. What the Messages API now rejects, with a 400 error, is citation data attached to text on the user side: a non-empty `citations` array on a `text` block in a `user` message. Text nested in a `search_result` block counts too. Deleting the `citations` field from the affected blocks resolves the error.